Knowledge work contains a lot of repetitive, time-consuming tasks, and one startup takes them on by pairing an autonomous agent with an AI-native workspace. That company is Athena Intelligence, led by founder and CEO Brendon Geils. Five kinds of organization make up the customer base listed in Anthropic's case study on Athena: government agencies, healthcare systems, financial services organizations, law firms and Fortune 500 enterprises.